**Handing off repetitive clicking on a supplier's website**

Dana manages purchasing for a bakery and spends her mornings on a wholesaler's website, opening product pages one after another to check them. She wishes an assistant could do the looking and clicking while she works beside it.

Claude in Chrome fits this need. It is a browser extension that allows Claude to read, click, and navigate websites alongside the user. Dana can launch a task from three places: the side panel in her Chrome browser, Claude Cowork, or Claude Code. It requires a paid Claude plan.

The extension lets Claude interact directly with websites on her behalf, and that carries risk. Anthropic enhances Claude in Chrome with its safety classifiers, but it is still risky. Before her first task, Dana should read the Claude Help Center article "Use Claude in Chrome safely."